A volunteer at a community radio station finds three notebooks on a shared drive that once turned show notes into social posts. Each names a different older Claude model, and none of them runs against the Claude API anymore. He wonders whether the names are mistyped.

The IDs are real, but all three Claude 3-generation models are Retired, meaning no longer available. `claude-3-7-sonnet-20250219` was deprecated on October 28, 2025, and `claude-3-5-haiku-20241022` was deprecated on December 19, 2025; both were retired on February 19, 2026. `claude-3-haiku-20240307` was deprecated on February 19, 2026 and retired on April 20, 2026.

Requests to them fail, and on the Claude API the Messages API returns a 404 `not_found_error`. Each notebook needs an active model instead, such as `claude-sonnet-5-6` or `claude-haiku-5-5`, followed by a test of the output. These dates apply to Anthropic-operated platforms; partner-operated ones such as Amazon Bedrock can differ.